`respond_by` holds the deadline on a Safety Notice, and it's `null` when the notice sets none. A Safety Notice is a message from Anthropic, readable through the Safety Cases API (beta, part of the Compliance API), that concerns one or more of your Safety Cases or your organization as a whole. Notices aren't a dependable reminder system. An open Safety Case with no file in your Case bucket, the bucket where Anthropic can write Safety Case files, gets no automatic reminder.